**Which programs can Claude open in a computer use sandbox? Browser only?**

*I'd like it to look something up online and then put the result in a spreadsheet.*

More than a browser is available. The sandboxed computing environment for Claude's computer use tool includes preinstalled Linux applications that Claude can use to complete tasks, such as Firefox, LibreOffice, text editors and file managers. For your task, Firefox covers the lookup and LibreOffice the spreadsheet. Claude operates them through screenshots plus mouse and keyboard actions, which your application performs in an environment you control. If a job ever stays entirely inside webpages, the browser use tool is a closer fit than computer use.